**Moving all traffic in one night**

An online chess academy generates move-by-move commentary and plans to switch every game to Claude at midnight. The developer compared expected peak volume with the organization's throughput ceiling, found room, and scheduled a single cutover.

That check covers only one of two constraints on Claude Models on Google Cloud (Anthropic managed), the Claude API that Anthropic runs and the academy reaches through its Google Cloud project:

* **Rate limits** are managed by Anthropic. They're shown in the Claude Console at `platform.claude.com/spending/rate-limits` and can be read with the Rate Limits API.
* **Ramp limits** cap how fast the Anthropic organization's token usage on a model can grow.

A jump from little usage to full volume is the kind of growth that ramp limits cap, even when the final level fits within the rate limits. The migration plan should account for the pace of growth on each model as well as the peak.